**A pairing session on programmatic tool calling with the Claude API**

Two engineers were reading a response that ended with `stop_reason: "tool_use"`. It held a `code_execution` call with no result and a `tool_use` block for one of their own tools.

"So code execution hasn't started," the newer one said. "The API is holding it until our tool answers."

"That would be true if Claude had called both tools directly," her colleague replied. "Look at the `caller` field on the `tool_use` block. It names the `code_execution` block. This is programmatic tool calling, where code running in the code execution tool calls our client tool. That code has started, and it is paused until it gets our `tool_result` blocks."

"Does my reply change?"

"The user message is identical: `tool_result` blocks only. You also pass back the `id` from the response's `container` field. Sending them resumes the running code. No deferred tool is being launched."

She sent the results and got another `tool_use` block. "There's still no result for `code_execution`. Did it fail?"

"The result block for that call arrives once the code completes, and that can take more than one round of tool results. Keep answering."

"Is the container relevant anywhere else?"

"With `pause_turn`, the stop reason that the API returns when it pauses its server-side loop on a long turn. If the paused response includes a `container`, as it does with the code execution tool, send that ID in the continuation request. Leave it out and the request runs in a new container, so the files from earlier in the turn are lost."